Reframing a clip, adding auto-captions and censoring sensitive moments are the three kinds of edit refinement named for one plugin in the Claude marketplace. The same plugin groups clips into collections so that they stay organized. These features belong to OpusClip, which its listing describes as turning long videos into short clips inside Claude.